A subtitle-translation service closes its connection and ships the file as soon as the agent stops producing text. Some files go out with the last scenes untranslated.

The client is treating a wait as an ending. In Claude Managed Agents (beta header `anthropic-beta: managed-agents-2026-04-01`), `requires_action` says that the agent has not finished and that the session needs something from the client. Two replies fit, both POSTed in an `events` array to `/v1/sessions/$SESSION_ID/events`:

- `user.tool_confirmation` answers a paused tool call, one whose event shows `"evaluated_permission": "ask"`. It carries that event's `id` as `tool_use_id` and a `result` of `allow` or `deny`, with `deny` for unattended runs.
- `user.custom_tool_result` returns the output of a custom tool that the client has run, using `custom_tool_use_id` and `content`.

On `requires_action`, the service should send the matching reply and keep reading events instead of delivering the file.